# How Claude Desktop removes inactive Cowork tasks under the HIPAA configuration

Cowork (local mode) means Cowork sessions that run in Claude Desktop on a member's macOS or Windows computer and keep their task data there. The HIPAA configuration is an organization setting on Claude Enterprise plans, for organizations that handle protected health information and have a Business Associate Agreement with Anthropic. With it applied, Claude Desktop deletes Cowork tasks that have been inactive for longer than `cleanupPeriodDays`.

Administrators set that value in Claude Code's managed settings. It is the number of days the organization's records policy lets a computer keep tasks, written as a whole number of 1 or more. When no managed value exists, Claude Desktop uses the value in the member's `~/.claude/settings.json`, or 30 days.

Starring or archiving a task does not protect it. Running or opening a task counts as activity. One kind of folder is exempt: task folders for background sessions that Dispatch created remain until an administrator deletes them.

Deletion happens through a check that runs after Claude Desktop starts and then every six hours while the app stays open. The check needs five conditions at once. Claude Desktop must be open, the member who owns the tasks must be signed in, that member must be switched to the organization, the computer must be online, and `cleanupPeriodDays` must be readable.

The last condition fails in two ways. If `managed-settings.json` can't be parsed, Claude Desktop skips the check and deletes nothing. It also skips the check when no managed value is set and the member's settings file either can't be parsed or holds an invalid value.